Sofia has seen teammates start repeating jobs in Claude Code in several different ways. Some give a time, some give only an instruction, and one types a single word. She can't tell which form she should use.

All of them use `/loop`, a skill bundled with Claude Code that runs a prompt on repeat while the session stays open. The interval and the prompt are each optional, and the combination decides the behavior:

```text
/loop 5m check the deploy
/loop check the deploy
/loop
```

The first line has both parts, so the prompt runs on a fixed schedule. The second has only a prompt, so Claude chooses the interval on each iteration. The third has neither, so the built-in maintenance prompt runs, or Sofia's `loop.md` file if one exists. Supplying an interval alone also runs that default prompt.